A site reliability engineer at a food delivery company has services calling Claude on Google Cloud's Agent Platform through several Google endpoints. He is building a spreadsheet to work out which key and bucket apply to each service.

Google-managed project data controls, a Claude API beta feature, set keys and buckets per region, and a request's region depends on the Google endpoint it is sent to:

- `us`: the US multi-region endpoint and the regional endpoint of every location whose name starts with `us-`.
- `eu`: the EU multi-region endpoint and the regional endpoint of every location whose name starts with `europe-`.
- `sg`: the `asia-southeast1` regional endpoint.
- `global`: the global endpoint, wherever Google serves the request.

A service using the global endpoint counts as `global` even if Google serves it in Europe. These codes key the `external_key_ids` and `buckets` maps of the Update Google-Managed Project Data Controls endpoint. Anthropic may add regions.